**I'm writing retry logic for resume calls. Which failures should reuse the token, and what does each attempt cost me?**

For the Resumable Messages beta on the Claude API (header `resumption-2026-10-08`), resend a resuming request with the same resumption token after any of these:

- a 429 error
- a 5xx error, including a 529 with the code `resumption_token_check_unavailable`
- a stream `error` event
- a response that never arrives

Retries have consequences. The API bills each one that it serves, each served retry generates new output, and server tools can run again. After a failed stream, remove its new output from your display.

Keep 400 errors with a `resumption_` code, and `thread_` codes, out of this loop, since they have their own fixes.